**Q: I want my MCP server to edit code on disk, run Git operations, and talk to the Docker install on my laptop from Claude Desktop. Local bundle or remote connector?**

Go with the local bundle. An MCP Bundle (MCPB) is a `.mcpb` archive whose server Claude Desktop installs and which runs on your machine over stdio, whereas a remote connector runs on the developer's servers over HTTPS.

Everything on your list is a reason to pick MCPB. Direct filesystem access for code editing and Git operations is one. Integration with locally installed tools, such as Docker, IDEs, and databases, is another. The same recommendation covers hardware integration and desktop application control, should your server later need either of those.